# Checklist: when Claude Code token numbers look wrong in a GenAI-convention backend

A backend that follows the OpenTelemetry GenAI semantic conventions, a shared naming scheme for generative AI telemetry, can show Claude Code token figures that seem too low, missing, or suddenly higher. Each symptom has its own check.

**Input tokens look too low.** See which field you mapped as the input total. Three Claude Code counts exclude tokens read from or written to the prompt cache: `input_tokens` on the `claude_code.llm_request` span, `input_tokens` on the `api_request` event, and the `"input"` type of the `claude_code.token.usage` metric. The conventions recommend a total that includes cache reads and writes, so any of the three understates that total for a request that used the cache.

**Cache figures are missing.** Confirm the attribute mapping:

| Claude Code attribute | GenAI convention attribute |
| - | - |
| `cache_read_tokens` | `gen_ai.usage.cache_read.input_tokens` |
| `cache_creation_tokens` | `gen_ai.usage.cache_write.input_tokens` |

If only cache writes are missing, the backend may expect the name from older versions of the conventions, `gen_ai.usage.cache_creation.input_tokens`. Use the name that your backend expects.

**Totals jumped.** Check the Claude Code version. Starting with v2.1.349, Claude Code logs requests that earlier versions sent without logging, which can raise request counts, token totals, and costs on a dashboard after an upgrade. The extra `api_request` events cover cancelled or failed responses, which carry `request_status`, along with background requests such as model validation, quota, and API key checks.